**Q: Artifact tool, list action, TypeScript Agent SDK. No `path` in the result. Bug?**

That is expected. `ArtifactOutput` in the TypeScript Agent SDK is a union of two shapes, and the top-level `url` and `path` belong to the publish action. When the `Artifact` tool lists, it returns an `artifacts` array in their place. Every row has a `title` and a `url`, and may also have `updatedAt` and `lastViewedAt` strings.

```typescript
{
  artifacts: Array<{
    title: string;
    url: string;
    updatedAt?: string;
    lastViewedAt?: string;
    // other optional field omitted
  }>;
  truncated?: boolean;
  // other optional fields omitted
}
```

The array may not be complete. The `truncated` field is set when more artifacts exist than the requested limit, so check it before treating the rows as the full set.